**List RBAC Role Permissions endpoint (Claude API)**

List RBAC Role Permissions is the Claude API endpoint `GET /v1/organizations/rbac_roles/{rbac_role_id}/permissions`. It returns the permissions that one RBAC (role-based access control) Role grants. The caller identifies the role by placing its ID in the `rbac_role_id` path parameter. The endpoint belongs to the RBAC Roles API, which is available to Claude Enterprise organizations only.

```bash
curl https://api.anthropic.com/v1/organizations/rbac_roles/$RBAC_ROLE_ID/permissions \
    -H 'anthropic-version: 2026-10-21' \
    -H "Authorization: Bearer $ANTHROPIC_API_KEY"
```